**Zoom Cobrowse SDK session errors by cause**

The `zoom-cobrowse-sdk` skill, part of the partner-built Zoom plugin for Claude in the GitHub repository anthropics/knowledge-work-plugins, sorts session error codes of the Zoom Cobrowse SDK by what went wrong. Its troubleshooting guide `troubleshooting/error-codes.md` is indexed with these groups:

| Cause | Codes |
|---|---|
| Session start/join failures | 1001, 1011, 1016 |
| Session limit errors | 1002, 1004, 1012, 1013, 1015 |
| PIN code errors | 1006, 1008, 1009, 1010 |